**I enabled alerts that treat 404 from the Access Transparency log as "not ready yet" and 401 as "auth problem". Safe split?**

Not quite, because some authentication failures on Anthropic's transparency log endpoints (beta) arrive as `404`:

- `404`: no key was sent, or the key is neither a Compliance Access Key nor a Console Admin API key.
- `401`: the key is invalid, deactivated or expired.
- `403`: the key lacks the required scope.

A valid key also gets `404` when the requested position is unavailable or when it has no log to read. In that last case, the Compliance API deliberately gives no hint whether the organization is outside the key's scope, doesn't exist, or has no log yet. Check the key before assuming a `404` is temporary.